**Briefing: the VideoRecompress Studio plugin for Claude**

VideoRecompress Studio is one of the plugins listed in the Claude marketplace on claude.com. Its listing describes it as a way to use VideoRecompress Studio on a Windows PC from an AI agent. The job it covers is making video files smaller, using H.265/AV1 and GPU encoding, meaning encoding performed on the computer's graphics processor. It can be applied to one file or to a whole folder, and the listing states that it runs locally on the user's files.

The plugin includes two components:

- **Videorecompress Studio**, which is marked as running on the user's computer.
- **contenta-video**, which compresses and re-encodes video files with the VideoRecompress Studio CLI. A CLI is a command-line interface, and this one's command is `videorecompress`.

The description of contenta-video also says when the component is meant to be used. The occasions it names include a user asking to shrink videos, a user asking to convert them to H.265/HEVC, AV1 or VP9, and a user asking to prepare videos for WhatsApp. H.265/HEVC, AV1 and VP9 are video encoding formats, and H.265 and HEVC are two names for the same one.

The formats appear in two places in the listing, with a small difference. The headline description of the plugin mentions H.265 and AV1, while the description of contenta-video adds VP9 to the conversion targets.